Asking Claude Opus 5.6 a single question with the Anthropic Go SDK builds outward from the text. The question becomes a text block through `anthropic.NewTextBlock`, the block becomes a user message through `anthropic.NewUserMessage`, and the message goes into the `Messages` slice of `anthropic.MessageNewParams`. Those params are sent by `client.Messages.New`, whose `err` result then needs a check.

```go
params := anthropic.MessageNewParams{
    Model:     "claude-opus-5-6",
    MaxTokens: 16000,
    Messages: []anthropic.MessageParam{
        anthropic.NewUserMessage(anthropic.NewTextBlock("What is the capital of France?")),
    },
}
response, err := client.Messages.New(context.Background(), params)
if err != nil {
    log.Fatal(err)
}
```